**Headers to preserve on `/v1/messages` traffic from Claude Code**

When a gateway receives Claude Code traffic on `/v1/messages`, its forwarding rules need to leave the `anthropic-beta` and `anthropic-version` request headers intact. If the developer's claude.ai login authenticates the request to Anthropic, the `Authorization` header joins that list. Serving `/v1/messages/count_tokens` for token counting is optional. These rules describe the Anthropic Messages format, one of the three formats an LLM gateway can expose to Claude Code, and the client selects it by setting `ANTHROPIC_BASE_URL`.